**Why widget counts and lists vanish or differ between devices**

A tally entered on a phone's Claude-made widget won't sync to a tablet, and a backup won't hold it, because such entries are stored on the device used to enter them. Several events erase them, including signing out, an ended session (through expiry or Log out of all devices), uninstalling Claude, and clearing the app's storage. Local storage doesn't prevent the widget from passing entries to Claude, a connected app, or an allowed site. This is how custom home screen widgets in Claude for Android handle data during their beta on Pro, Max, and Ultra plans.